A spreadsheet-automation vendor has two Anthropic organizations. The older one already has HIPAA readiness enabled. The newer one runs on Claude Platform on AWS and has a Zero Data Retention (ZDR) arrangement. A developer sketches a shortcut: assume the older setting carries over, or else turn it on for a single workspace.

Both ideas fail. HIPAA readiness on Claude Platform on AWS applies to the whole organization, and it doesn't carry over from another Anthropic organization.

The ZDR arrangement also matters, because enabling HIPAA readiness in the Claude Console requires an organization without ZDR. The vendor has to set up a separate organization in another AWS account, and that organization needs its own active private offer. Someone with the Admin role then uses the **HIPAA compliance** card, which can take a day or more to appear after the offer is accepted. Once enabled, the configuration can't be disabled.